# allowedProviders when winding down Claude Enterprise

`allowedProviders` is one of the Claude Code managed settings deployed for Claude Code CLI users when an organization moves from Claude Enterprise to a cloud provider. In the wind-down phase, admins narrow it to the new provider. The exception is any computer where the user stays signed in to claude.ai in Claude Desktop; it isn't narrowed there. Admins also retire their server-managed settings at this stage.